**Glossary of four terms for self-hosted Claude Managed Agents**

Self-hosted Claude Managed Agents is available by request through your Anthropic account team. If your Claude Console organization already has access, sign in at platform.claude.com and switch to that organization. These four terms recur when you configure a server.

**Inference provider.** The service that answers your server's model calls, named by `inference.provider`: `anthropic` (the Claude API), `bedrock`, `vertex`, `foundry` or `gateway` (your own model gateway). Web tools, inference region, model fallback, fast mode and async tools all depend on it, and support can differ further by model and region. A missing feature doesn't always produce an error, so check support and the provider's own documentation before choosing or switching. If you plan to use risk detection, check its availability details as well.

**Region pin.** An agent's choice of where inference runs, set with `inference_geo` (`inferenceGeo` in Java and PHP, `InferenceGeo` in C# and Go). It works with the `anthropic` provider.

**Server-side model fallback.** With `anthropic`, another Claude model can answer a request that a safety classifier declined. The server asks for this by default, with one exception: agents that have a region pin.

**Fast mode.** An agent requests it by setting `speed` (`Speed` in C# and Go) to `"fast"`. Two parties have to support it for the model: your server must accept it, and your provider must serve it. A successful save confirms only the first. When the provider doesn't serve the model in fast mode, the saved agent's turns can fail, so omit `speed` unless both conditions hold.